Three rival drink brands are on a market researcher's shortlist, and his director wants them compared on one page, with a few quotes in respondents' own words. The Cafeteria connector for Claude handles this kind of request: it analyzes named brands or topics side by side using Cafeteria's responses from young consumers, known as Gen Next. For each brand or topic he names, it gives mention counts, the number of unique respondents, breakdowns by age, gender and state, and sample verbatim responses, meaning answers as respondents gave them. He names the three brands in Claude and gets those same four kinds of information for each. The comparison covers only the responses his organization can access through its Cafeteria account.